Marcus, a Windows systems administrator, remembers pressing a key on Claude Code's permission prompts to get an explanation of a PowerShell command before approving it. After updating, the key explains nothing, and forcing an old config value to `true` has not brought it back.

The feature no longer exists. Claude Code v2.1.257 removed the `Ctrl+E` command explanation on Bash and PowerShell permission prompts, together with the global config key `permissionExplainerEnabled`. Setting that key has no effect on current versions, whichever value Marcus gives it.

Through v2.1.256, pressing `Ctrl+E` on a Bash or PowerShell permission prompt showed a model-generated explanation of the command. The key was a Boolean in `~/.claude.json` with a default of `true`, and setting it to `false` turned the shortcut off.